**Summarizing Slack activity you missed**

A person returning to a long Slack thread, a busy channel or a pile of items that need their response can have Claude summarize it. No tool such as Google Drive, an issue tracker or GitHub has to be linked to the channel for this to work, and people in any role can use it. In Claude Tag, where Claude is invoked in Slack with `@Claude`, this use case is called "Catch up".